A sales operations lead feeds a quarterly report full of charts to her team's question tool and wants every answer tied to a page, including answers about the bar graphs. The Claude API's citations feature, supported on all current Claude models, covers part of this. When a PDF is sent as a document block with `"citations": {"enabled": True}`, its images are processed, but only its text content can be cited at this time. A statement supported by a sentence in the report can come back with a `page_location` citation, which gives the passage and its page numbers. A chart image cannot be the target of a citation. Her developer should therefore not require a reference for every claim about a graph, and the tool's interface should tell the team that references point to the report's written text.